Where should the cache marker go? A wholesale bakery's developer has spent an afternoon on that question. Her production-planning agent consults a stronger model many times per conversation, and she wants to pick the spot where that model's cached portion ends.

There is no spot to pick. Her agent uses the advisor tool (Messages API, beta header `advisor-tool-2026-03-01`), in which an executor model gets guidance from an advisor model. The tool's `caching` object covers the advisor's own transcript:

```json
{
  "type": "advisor_20260301",
  "name": "advisor",
  "model": "claude-opus-5-6",
  "caching": {"type": "ephemeral", "ttl": "5m"}
}
```

On content blocks, `cache_control` marks a cache breakpoint. The advisor's `caching` does not work that way. It is a switch: an object with a `ttl` of `"5m"` or `"1h"` turns advisor caching on, and `null`, the default, leaves it off. The server decides where the cache boundaries fall.